# Why Claude needs a tool to look closer

A person who cannot read a small label leans toward the page. Claude has no such move. An image sent through the Claude API is seen a single time, at a fixed effective resolution, and a chart label or two nearly touching lines that are too small at that resolution stay unreadable. Rewording the prompt does not bring the detail back.

The Claude Cookbook notebook "Giving Claude a zoom tool for reading fine image detail", published on November 22, 2025, supplies the missing move. It is written for the Anthropic Python SDK and runs `claude-fable-5`. Its zoom tool lets Claude request a closer view of any region. The tool cuts that region from the full-resolution original image and sends it back enlarged, so that the small thing becomes legible.

The tool works inside a loop, which runs as follows:

1. A single user message delivers both the question and the image.
2. Claude takes in the image as patches of 28 by 28 pixels.
3. If a detail it needs is too small, Claude calls the zoom tool.
4. The application replies with the magnified crop.
5. Steps 3 and 4 repeat until Claude gives its answer.

Charts serve as the notebook's running example, but the pattern is not tied to charts. The condition that matters is that the detail is small in relation to the whole image. Dense documents, diagrams, UI screenshots, schematics, scanned forms and photos of labels all meet that condition, and the same crop-and-magnify loop applies to each of them.